The `validate-plugins` action in anthropics/claude-plugins-community has inputs for clone hosts, timeouts and the npm registry. `allowed-hosts` is the SSRF (server-side request forgery) allowlist for clone hosts and defaults to `github.com gitlab.com bitbucket.org`. `external-timeout-secs` is the per-plugin timeout for cloning and validating, with a default of `120` seconds. `npm-registry` is optional, empty by default, and points to an internal npm mirror.